The AWS Data Analytics plugin, according to its Claude marketplace listing, covers six kinds of workflow: data lake, analytics, search, streaming, ETL (extract, transform, load), and orchestration. Ten services are named for this work. They are S3 Tables, AWS Glue, Athena, Amazon Redshift, Amazon OpenSearch Service, Amazon MSK, Amazon Managed Service for Apache Flink, Amazon MWAA, Amazon SageMaker Catalog, and Amazon EMR.